Assuming that Claude could only fill in text fields, the developer of a guided-kayak-tour site squeezed everything into strings. Tags arrive as "weather, guide, parking" and get split on commas, while the score arrives as text and gets converted by hand.

A schema for structured outputs on Claude Platform can combine types. Structured outputs make Claude's response follow a JSON schema sent with the request, and in the Python SDK that shape is a Pydantic class:

```python
from pydantic import BaseModel


class Classification(BaseModel):
    category: str
    confidence: float
    tags: list[str]
    sentiment: str
```

Two of the fields, `category` and `sentiment`, are plain strings. Beside them, `confidence: float` holds a numeric confidence score and `tags: list[str]` holds a list of tags. He passes the class as `output_format=Classification` to `client.messages.parse()` with a supported model such as `claude-opus-5-6`, and drops both the splitting and the conversion.